**How Anthropic validates a JWT-SVID**

A JWT-SVID is the signed JSON Web Token that a SPIFFE implementation issues to carry a workload's identity. When a workload presents one to authenticate to the Claude API through Workload Identity Federation (WIF), Anthropic reads its `iss` claim and matches it against a registered federation issuer. In `discovery` mode, Anthropic then fetches the JSON Web Key Set (JWKS) through that issuer's OIDC discovery document, which supplies the trust domain's signing keys.